**Q: The repo is private and only three of us have access. Is hardcoding the Claude API key honestly that bad?**

It is still a mistake to avoid. A key written into source code can leak, and the error that follows from a leaked key is a 401 `authentication_error` from the Claude API. That status is not retryable, so sending the request again will not help.

Keep the key out of the code and supply it through an environment variable. The variable for a Claude API key is `ANTHROPIC_API_KEY`. While setting it, check whether `ANTHROPIC_AUTH_TOKEN` is also set. When both exist, the API key wins over the token, so a stale key fails even if the token is valid. Unset whichever one you don't mean to use.